**Help desk ticket: "my teammate's command works, mine doesn't"**

**Reported by Hollis:** We both logged in to a profile called `team` with the `ant` CLI for the Claude API, and we both run version 2.17.0. Mei's command succeeds and mine fails auth.

```sh
ant --profile team models list            # Mei
ANTHROPIC_PROFILE=team ant models list    # Hollis
```

**Support:** Both forms select a profile for a single command, but they react differently to a leftover credential. An exported `ANTHROPIC_API_KEY` or `ANTHROPIC_AUTH_TOKEN` overrides profiles, and from 2.17.0 only a profile passed with `--profile` is exempt. On earlier versions even the flag loses. When this override happens, `ant` prints a note on stderr. Please look for it, and run `ant auth status` to see which credential source won.

**Hollis:** The note is there, and status shows an API key from my shell startup file. I changed it to an empty string. Still failing.

**Support:** An empty `ANTHROPIC_API_KEY=""` still counts as set, so `ant` now authenticates with an empty key. The variable has to be unset. To test without editing anything:

```sh
ANTHROPIC_PROFILE=team env -u ANTHROPIC_API_KEY -u ANTHROPIC_AUTH_TOKEN ant models list
```

**Hollis:** The note is gone, but the profile itself is rejected. It worked when I set it up long ago.

**Support:** Refresh tokens eventually hard-expire whether or not you use them. Run `ant auth login --profile team` once more before trying anything else.

**Resolution:** Hollis removed the export line, logged in again, and the command succeeded.